**I mostly care about receivables and recurring billing rather than journals. What tools does NumbersGame MCP Square give Claude for that side of a client's Square account?**

NumbersGame MCP Square, the Claude marketplace plugin also called Numbers Game – Square, has these tools for customers, invoices, orders and subscriptions:

```
square_ar_aging
square_search_customers
square_create_customer
square_search_invoices
square_create_invoice
square_cancel_invoice
square_search_orders
square_list_subscription_plans
square_list_subscriptions
square_cancel_subscription
```

These ten are part of the plugin's 24 tools. Changes inside Square, such as creating a customer or invoice, cancelling an invoice or cancelling a subscription, are always shown as a preview first and happen only after you confirm. A firm viewer, or a company set to read-only, cannot change anything.